The `video-sdk/linux` skill is part of the Zoom plugin, a partner-built Claude plugin in Anthropic's knowledge-work-plugins repository, and it gives guidance on the Zoom Video SDK for Linux, a C++ library. It flags five critical gotchas. First, Linux has no Canvas API. Second, PulseAudio is required for audio. Third, the SDK depends on its own bundled Qt5 libraries. Fourth, raw data should always use heap memory mode. Fifth, headless environments such as Docker need virtual audio devices.